Messages API support for Claude's web domain restrictions spans all five listed platforms: the Claude API, Claude Platform on AWS, Claude Models on Google Cloud (Anthropic managed), Claude Models on Google Cloud (Google managed), and Microsoft Foundry. Its status is Available on each, for all models. No other API has that reach: Managed Agents, which also accepts `allowed_domains` and `blocked_domains` for `web_search` and `web_fetch`, is listed on only the first three, in Beta.